**Code review: a skill version audit script for Claude Platform on AWS**

The script under review is meant to print all versions of a skill using the List Skill Versions endpoint.

```bash
if [ ${#SKILL_ID} -ne 32 ]; then
  echo "bad skill id"; exit 1
fi

curl https://aws-external-anthropic.$AWS_REGION.api.aws/v1/skills/$SKILL_ID/versions \
    -H 'anthropic-version: 2026-10-21' \
    --aws-sigv4 "aws:amz:$AWS_REGION:aws-external-anthropic" \
    --user "$AWS_ACCESS_KEY_ID:$AWS_SECRET_ACCESS_KEY" \
    -H "x-amz-security-token: $AWS_SESSION_TOKEN" \
    -H "anthropic-workspace-id: $ANTHROPIC_AWS_WORKSPACE_ID"
```

**Length check: please remove.** The `skill_id` path parameter is a string that uniquely identifies the skill, and both its format and its length may change over time. A test for exactly 32 characters would reject a valid ID after such a change. Pass the value through as it is.

**Authentication: approved.** The call uses the AWS form of the request. The region appears in the host and in the `--aws-sigv4` signing string, the access key pair goes to `--user`, and the session token is sent as `x-amz-security-token`.

**Headers: approved.** The endpoint accepts `anthropic-version` and `anthropic-workspace-id`, each defined as an optional string. The reference request for Claude Platform on AWS sends both of them, so keep them here.

**Pagination: missing.** One call returns one page, which may not be the whole list. The script should read the `next_page` token from each response, supply it as the `page` query parameter on the following request, and finish once `next_page` comes back as `null`.